**The "you aren't in a group" `400` error in the Claude apps gateway**

```text
API Error: 400 you aren't in a group that can use this gateway. Ask your administrator to add you to one
```

This error appears when every upstream in a Claude apps gateway has a `groups` list and the developer belongs to none of the listed identity provider (IdP) groups. The gateway contacts no provider for the request. An administrator resolves it by adding the developer to a listed group in the IdP, or by adding an upstream with no `groups` list. Upstream `groups` require Claude Code v2.1.314 or later on every replica.